**Q: Why does `/claude-api latency-optimize` keep fetching web pages before quoting a price or a header? Doesn't it already know them?**

It's not allowed to rely on recall for those. Availability, parameters, headers, limits and prices on the Claude API can change, so this claude-api skill workflow takes them from a page fetched during the current session. Memory doesn't qualify, and neither does the workflow's own guide.

Each lever, meaning each technique for cutting latency, names its row in the skill's list of live sources, which tells the workflow where to look. If the fetched page and the guide disagree, the fetched page wins. A page retrieved in some earlier session doesn't meet the rule, since the fetch has to happen in this one.